**Q: Code w/ Claude 2026 San Francisco was recorded, right? Can the talks be replayed?**

Yes. Code w/ Claude 2026 San Francisco, Anthropic's developer conference, was recorded, and Anthropic presented the recordings as "ready to replay." The material covers keynotes, demos and conversations with the teams behind Claude. One of the recorded sessions is "The capability curve", the May 6, 2026 talk by Alex Albert of Anthropic on where frontier model capability is going and what it means for developers building on Claude. That session's page on claude.com offers a "Watch recording" option.